**Is there a Claude plugin for working with pathology images?**

Yes. The Claude marketplace on claude.com lists a plugin called Concentriq LS, which connects Claude to Concentriq LS. Its listing sums up the purpose in one line: "Search, annotate, and get insights on your pathology images." The listing has an "Add to Claude" button and a list of the tools that the plugin gives Claude. Those tools cover all three parts of the tagline. For example, `list_images` lists images, `create_annotations` adds annotations, and `get_ias_analysis` retrieves an analysis. The plugin is meant for people whose pathology images are in Concentriq LS, and the listing says Claude only works with images the user already has access to.